An owner who prefers Notion or Canva output but has not connected that tool still receives the 30-day content brief, along with an explanation. Claude is instructed to fall back to the default HTML page in the house style, called the visual artifact, and to tell the owner that the unconnected tool is why the format differs. The instruction is part of the content-strategy skill of Anthropic's Small Business plugin, in the repository anthropics/knowledge-work-plugins.